The maintainer of a school-timetabling app pastes hard patches into a second chat window by hand, asking a stronger model to check what Claude Opus 5.5 proposed. She wonders whether automating that habit pays.

On Claude Platform this is the advisor pattern: an executor model does the work and consults an advisor model along the way. Anthropic tested it on its internal agentic-coding benchmark of 370 repository tasks, with five attempts per task. A Claude Opus 5.5 executor at `high` effort with a Claude Fable 5.1 advisor scored 90.1% at $2.92 USD per attempt.

Claude Opus 5.5 alone at `medium`, its default effort, scored 86.6% for $0.84. The pairing gained 3.5 points for about 3.5 times the money, so she should weigh what those extra solved patches are worth to her.